# Decision guide: where to run self-hosted Claude Managed Agents

Self-hosted Claude Managed Agents has a Docker Compose stack for one machine and Helm charts for Kubernetes. Four questions settle which one to use and which host suits the Compose stack.

**Is this deployment for production?** If so, deploy on Kubernetes with the release's two Helm charts, which is Anthropic's recommendation. Choose the Compose stack only for development.

**Does the candidate machine hold anything valuable?** The Compose stack executes agent tools in containers on the Docker host. If a laptop contains files that you need to protect, pick a different machine.

**Who can reach the server's port?** The Compose stack serves plain HTTP. Its default is to publish port 8400 on `127.0.0.1` alone, the Docker host's loopback address. The Docker Engine version matters here: under some releases older than 28.3.3, other machines on the host's local network can also connect to that port. Install the latest Docker Engine before you start.

**How many CPUs does the host have?** The stack calls for two or more, on either x86-64 or Arm. A smaller host needs one extra setting. When you create `.env`, the file beside `docker-compose.yml` that holds the stack's secrets, set `CMA_SANDBOX_CPUS` to the number of CPUs that the host has.

| Situation | Choice |
|---|---|
| Production | Kubernetes with the two Helm charts |
| Development, spare host with two or more CPUs | Compose stack |
| Development, spare host with one CPU | Compose stack with `CMA_SANDBOX_CPUS=1` |
| Host holds data to protect | Use another machine for the Compose stack |